**Loading every tool definition on every turn**

Some Claude Agent SDK agents should see their whole tool set in context at all times, with no search step. One example is an agent with fewer than about 10 tools that fit comfortably in the context window, where upfront loading is typically faster. Because tool search is on by default, you have to turn it off to have every definition present on each turn. The setting that does so is the value `false` for the `ENABLE_TOOL_SEARCH` environment variable.